Dmitri teaches an evening programming course and is preparing a lesson on extending Claude Code. He wants material whose main text is short enough to read in class, with deeper reading and runnable samples available for students who want more.

Every skill in Anthropic's plugin-dev toolkit, the Plugin Development Toolkit for Claude Code plugins, follows a pattern called progressive disclosure that suits this. Its layers are lean core documentation, detailed references, working examples and utility scripts.

The hook-development skill shows the pattern clearly. Its core `SKILL.md` runs 1,619 words. Behind it sit three reference docs (patterns, migration, advanced techniques), three example hook scripts (validate-write, validate-bash, load-context) and three utility scripts (`validate-hook-schema.sh`, `test-hook.sh`, `hook-linter.sh`). Dmitri can assign the core file in class and point curious students to the references and examples afterward.